**What to put in a message about a Claude directory submission**

Three details belong in any message to Anthropic about a plugin bundle or MCP connector submission: what the listing is called, which organization submitted it, and its current status in the developer portal. Reading that status comes first, because it may show that the next step is Anthropic's and the developer owes nothing. The two statuses that signal this are **Scanning** and **In review**.